**Batching output from a long-running tool call**

When a test job prints 40 lines between two Claude API requests, forwarding them one at a time would take 40 requests and 40 responses from Claude. Collecting the lines and placing them in one `tool_result` block takes one of each. This batching is the recommended way to send progress updates, the late results with a `status` of `running` that report on an async tool call before it ends.